Prompt caching on Claude Opus 4.6 has three prices, each quoted per million tokens (MTok). A 5-minute cache write costs $6.25 / MTok, and a 1-hour cache write costs $10 / MTok. A cache read costs $0.50 / MTok, which is 10% of this model's $5 base input price. The read percentage differs by model, so these figures describe Claude Opus 4.6 specifically.